A scientist who wants better output from AI without giving up control of their work and decisions can learn seven habits for that purpose. None of the seven is tied to a particular task or a particular AI tool. They are taught in Claude Academy's beta course AI Fluency for Scientists, in the group of lessons titled "Build good habits for working with AI."